Tool input that shows up in one go as the call ends, when a progress display expected it piece by piece, can be normal in a Claude Messages API stream. This might happen when the call is a strict tool call. Execution should still wait for the stop reason `tool_use`, because the `tool_use` block can remain open without a `content_block_stop` event.